`dig +short` is the command for checking how an MCP server's hostname resolves for claude.ai connectors. Run it from a machine outside your own network, since claude.ai connects from Anthropic's servers rather than from your machine:

```
dig +short your-server.example.com
```

A public DNS lookup service works as an alternative. Every address in the output must be globally routable; otherwise Claude rejects the connection with "Couldn't reach the MCP server."